**Can I tidy up old assistant turns before resending them to Claude Fable 5.1?**

*My agent loop strips the thinking out of earlier replies to keep the stored history neat. Is that fine on Claude Fable 5.1?*

Don't do it. Treat the conversation as append-only, meaning it grows only at the end. When the Claude API returns an assistant turn, add it to `messages` exactly as received, with its thinking blocks (the content blocks that carry the model's reasoning) still in place. Earlier turns stay untouched from one request to the next. In the Python SDK, where `response` is the reply you just received, the step looks like this:

```python
messages.append({"role": "assistant", "content": response.content})
```

New user turns and tool results then go after it.